**Automatic caching in `client.messages.create(...)`**

Automatic caching is the simplest form of prompt caching, the Claude API feature that lowers the cost of repeated context. In the Python SDK it is enabled with `cache_control={"type": "ephemeral"}`, written as a top-level argument beside `model`, `max_tokens`, `system` and `messages`. The API then caches the last cacheable block of the request. The first call is billed in full, and later calls are cheaper for the cached portion.

```python
response = client.messages.create(
    model="claude-opus-5-6",
    max_tokens=16000,
    cache_control={"type": "ephemeral"},
    system=large_document_text,
    messages=[{"role": "user", "content": "Summarize the key points"}]
)
```